**Q: I assumed that anything my MCP server sends back ends up in front of the model. I write detailed messages in my JSON-RPC errors, so the model reads them, right?**

That assumption is wrong for one kind of error. SEP-1303, a Final proposal for the Model Context Protocol (MCP) created 2025-08-05, explains that Protocol Errors, the standard JSON-RPC errors, are caught by the MCP client at the application level. The only errors forwarded back to the model are Tool Execution Errors, which are tool results carrying `isError: true`.

However carefully you word a Protocol Error, the model cannot see it. A message meant to help the model fix its arguments belongs in a Tool Execution Error. The proposal is kept as a historical record; the current MCP specification holds the authoritative requirements.